Because Claude Code runs on the user's machine, it receives the authorization code from Asana's OAuth flow on a local listener. For that reason the Asana plugin's redirect address deliberately uses `localhost`. Whatever port appears in that address must be the same one passed as `--callback-port` to `claude mcp add`. In the Asana plugin README the port is 8080, giving the callback URL `http://localhost:8080/callback`.